# Field cards: endpoint quirks in the Compliance API

Every `/v1/compliance/*` call on Claude Platform draws on one shared request limit. These cards list what else applies to each endpoint family.

### Local sessions (run on users' machines)
- Extra budget: none. Only the shared limit counts.
- Quirk: `GET /v1/compliance/apps/sessions/local/{session_id}/messages` might answer a page of a very large session with a 429 coded `transcript_read_server_busy`. Either `order` value can produce it, and no other endpoint returns it.

### Remote sessions (run in the cloud)
- Extra budget: a second request budget.
- Quirk: the list has a lower limit for requests with `order_by=updated_at`.

### Security posture
- Extra budget: a lower limit belonging to the endpoint.
- 403: the scope check precedes the rate limit, so a key without the scope spends no quota.
- 404: charged to both the shared limit and the endpoint's limit when Security posture isn't available to the requested organization, when its Security posture page has been turned off, or when the endpoint doesn't serve it.

### Deletes in the new projects experience
- Covers: `DELETE /v1/compliance/apps/projects/{project_id}` on such a project, and `DELETE /v1/compliance/apps/chats/files/{claude_file_id}` on one of its files.
- Extra budget: a delete budget for the parent organization, in addition to the shared limit.
- 429 from that budget: `retry-after` is `1`, which is only a minimum. Switch to exponential backoff if it happens again.
- 503 with no error code: the delete might have run in part or in full. Handle the retry as you would after a timeout.